**Output cap on `read_page`**

`read_page`, the Claude Messages API browser tool that returns a page's accessibility tree, caps its output at 50,000 characters. When a read exceeds the cap, it should be narrowed in one of two ways: pass `ref` to read only the subtree under one element, or pass a smaller `depth` to limit how deep the tree goes. The following input applies both:

```json
{
  "ref": "ref_7",
  "depth": 5
}
```